Asking Claude to use a service, in a Slack channel that has the Bundle attached, is the way to test a credential you just added. Let about a minute pass before you ask. The test falls to you because the secret of a new Claude Tag Bundle credential isn't tried against the service by the Claude Tag API, the beta available only to Claude Enterprise organizations.